A student has defined a temperature function for Claude and wrapped it in a server object named `weather_server`, yet her script never makes use of it. She has written the definitions but hasn't connected them to the conversation.

Defining a custom tool in the Claude Agent SDK is separate from calling it. The tool lives in an in-process MCP server, one that runs inside the application, and two steps put it to work:

1. Pass the server to `query` through the `mcpServers` option (`mcp_servers` in Python).
2. List the tool's fully qualified name, `mcp__{server_name}__{tool_name}`, in `allowedTools` (`allowed_tools` in Python) to pre-approve its calls.

In Python, her options become:

```python
options = ClaudeAgentOptions(
    mcp_servers={"weather": weather_server},
    allowed_tools=["mcp__weather__get_temperature"],
)
```

She hands `options` to `query`. The first setting registers the server with Claude, and the second pre-approves calls to `get_temperature`.